A chess coaching site runs long game-analysis sessions and gets notified when one goes quiet. The developer wants to know why it stopped. The notification does not say, so she fetches the session and searches every field for a reason, with no luck.

In Claude Managed Agents, `stop_reason` is in neither place. The webhook body is thin, and the session object has no `stop_reason` field. The value comes from listing the session's events. After a `session.status_idled` webhook, she lists the events for that session, finds the latest `session.status_idle` event and reads its `stop_reason`.

The result decides what the site does next. The agent may be waiting for a tool approval, a custom tool result or the next message. If the value is `budget_reached`, further `user.message` events return a 400, and only changing or removing the budget resumes the session.